A developer at an appliance maker split the repair manuals into small pieces, converted each piece directly into a search vector, and now finds that technicians' questions often pull up the wrong passage.

Summary indexing is the technique to try next. It is Level 2 of the Claude Cookbook guide on retrieval augmented generation (RAG), published July 2, 2024. In RAG, Claude answers using material retrieved from a knowledge base, and the pieces of that material are called chunks. Rather than embedding each chunk directly, the developer first has Claude write a concise summary of it. The summary does not replace the manual's text: summary and original content go through the embedding process together. The guide's Python code produces the summaries with `claude-haiku-5-5` and the embeddings with Voyage AI, and it presents better retrieval as a potential result of the change.